`allowed_domains` and `blocked_domains` stack in multiagent Claude Managed Agents sessions, where a coordinator agent delegates to the agents on its roster. A roster agent's `web_search` and `web_fetch` calls are bound simultaneously by its own lists, the lists of every agent that called it, and the coordinator's current lists. Allow-lists intersect, so a host must be permitted by all of them. Block-lists union, so a single block anywhere on the path excludes the host. A roster agent can therefore narrow web access but never widen it.